**Checking a flag the right way on Windows**

A flag such as `g_authenticated` can only change once the Zoom Windows SDK callback runs, and the callback runs only if Windows messages are processed. The wait therefore has to pump messages while it tests the flag:

```cpp
while (!g_authenticated) {
    MSG msg;
    while (PeekMessage(&msg, NULL, 0, 0, PM_REMOVE)) {
        TranslateMessage(&msg);
        DispatchMessage(&msg);
    }
    std::this_thread::sleep_for(std::chrono::milliseconds(100));
}
```

A loop that only calls `std::this_thread::sleep_for`, or a `cv.wait` on a `std::condition_variable`, skips that step and gets no callback. Both appear as common mistakes in the Zoom plugin's Windows message loop guide.